**Q: "Environment" in Claude Managed Agents: does that mean environment variables, or dev versus prod?**

Neither of those. In the Claude Managed Agents beta, an environment is the configuration that says where sessions run. A session is a running agent instance, and it runs within an environment.

There are two kinds of place to choose between. One is a cloud sandbox that Anthropic manages. The other is a self-hosted sandbox on your own infrastructure.

The environment is separate from the agent, which holds the model, system prompt, tools, MCP servers and skills. In the basic workflow you create the agent, set up the environment, and then start a session.